**Option names for the browser toolset's file policy? Both languages, please.**

Python's `BetaLocalFilePolicy` takes `upload_roots` (a list of paths), `download_dir` and `expose_download_paths`. TypeScript's `BetaNodeFilePolicy` takes `uploadRoots`, `downloadDir` and `exposeDownloadPaths`. Both belong to the beta browser toolset in the Claude SDKs.

```python
from anthropic.tools.browser import BetaLocalFilePolicy

policy = BetaLocalFilePolicy(
    upload_roots=["/task/uploads"],
    download_dir="/task/downloads",
    expose_download_paths=False,
)
```

```typescript
import { BetaNodeFilePolicy } from "@anthropic-ai/sdk/helpers/beta/toolsets/node";

const policy = new BetaNodeFilePolicy({
  uploadRoots: ["/task/uploads"],
  downloadDir: "/task/downloads",
  exposeDownloadPaths: false
});
```

With the expose option false, as here, the SDK leaves a download's `path` out of the state report. The path appears only when two conditions hold together: the option is true, and the file is inside the download directory.